Recoloring a whole page from one place, whether for a business's brand colors or through the dark-mode block, depends on components holding no literal hex colors of their own. Anthropic's small-business plugin therefore has each component rule take its colors from tokens (CSS variables), as the panel rule does:

```css
.panel {
  background: var(--paper-raised);
  border: 1px solid var(--line);
  border-radius: 6px;
  padding: 1.5rem;
}
```

This tokens-only rule covers every component and is part of the plugin's house artifact style, written down in `shared/artifact-style.md`.